A reporting rhythm of weekly flash, monthly review and quarterly board is put in place between day 31 and day 60 after a deal closes. The same window is used to hire for critical gaps, start developing a pipeline of add-on acquisitions, launch the top 3-5 value creation initiatives, and finalize the strategic plan and share it with the organization. This second phase of the 100-day plan is called "Plan & Initiate" in the value-creation-plan skill, part of Anthropic's anthropics/financial-services GitHub repository.